**Q: Can two of our Anthropic organizations share one bucket for EFS storage? And can I detach the encryption key later if I change my mind?**

The answer to both is no. In an Enterprise Frontier Safeguards (EFS) setup on Claude Platform, once you attach your bucket, no other Anthropic organization can use that bucket for customer-owned storage. A second organization would need a different bucket. Attaching a customer-managed key is permanent, so there's no detaching it later. Customer-managed keys are optional for EFS, which gives you room to decide whether you want one, and which one, before you create the workspace and attach it.